**Q: We run on Claude Platform on AWS and I'd love to automate onboarding: invite people, add them to workspaces, manage API keys. How much of the organization-management API can I actually use?**

Only part of it, and not the part you listed. Four groups of Admin API endpoints work on Claude Platform on AWS:

- workspaces
- external keys for CMEK (customer-managed encryption keys)
- telemetry destinations
- usage and cost analytics (beta)

The endpoints for members, workspace members, invites, API keys and rate-limit reports are unavailable, and so are the legacy usage and cost reports (`GET /v1/organizations/usage_report/messages` and `GET /v1/organizations/cost_report`). You can script the workspaces themselves, but not their membership or the invites. For reporting, use `GET /v1/organizations/analytics/usage` and `GET /v1/organizations/analytics/cost`.